Tytus Gołas, CEO of the e-commerce customer service company Tidio, explained in Anthropic's customer story why Tidio chose Claude. "ChatGPT wasn't a good solution for us. We needed something more sophisticated and developer-friendly that we could integrate into our system. Then we found Claude and fell in love," he said. Gołas named three qualities that appealed to Tidio: quality, design, and attention to building a solution for SaaS creators.